Wanting alerts that still work next year, a developer for a laundromat chain's loyalty app rereads his filters. One recognizes machine-made changes by a service name that he saw in a log. Another discards any record whose values are missing from his hard-coded list.

Both filters are fragile, because new values can appear in the fields of Security posture activities from the Compliance API Activity Feed on Claude Platform. In his SIEM (security information and event management system), automatic changes should be identified by `actor.type`, not by the value of `actor.service`:

```sql
actor.type != "system_actor"
```

That condition is how Anthropic's sample rules leave out automatic changes. He should also keep activities whose `control`, `action`, or `status` value a rule does not list. A new `action` value can record an acceptance of risk, and his discard filter would throw that activity away.